**How do I see traces of my Claude API calls from a C# app?**

*I'm new to OpenTelemetry. I use the Anthropic C# SDK and just want spans to show up in my terminal. What's the smallest setup?*

Build an OpenTelemetry tracer provider, the object that collects spans (timed records of operations) and passes them to an exporter. Subscribe it to the SDK's source, `com.anthropic.sdk.csharp*`, and add the console exporter so that each span is printed:

```csharp
using Anthropic;
using OpenTelemetry;
using OpenTelemetry.Trace;

using var tracerProvider = Sdk.CreateTracerProviderBuilder()
    .AddSource("com.anthropic.sdk.csharp*")
    .AddConsoleExporter()
    .Build();

AnthropicClient client = new();
```

The source name ends with an asterisk, so copy it exactly. The `AnthropicClient` here is constructed with no options, and the provider is built before any call that you want traced.